# Two Outlets for a Subagent's Words, Compared

A subagent in a Claude Managed Agents (beta) multiagent session runs in its own thread and can put text in two places: a plain assistant message inside that thread, or a cross-thread message to the coordinator that delegated to it.

| | Plain assistant message | Reply to the coordinator |
|---|---|---|
| Where it goes | The subagent's own thread | The coordinator's primary thread |
| Live preview while generating | Yes, with `event_deltas[]` on the subagent's thread stream | Never |
| Event on the subagent's stream | Previewed through the `agent.message` opt-in | `agent.thread_message_sent` |

The second row explains silent workers. A subagent that only reports back streams no deltas, however correct the opt-in, since its reply rides an event that is not previewed. When an interface needs live text, the prompt should use both outlets in order. In the Python SDK:

```python
worker = client.beta.agents.create(
    name="Changelog summarizer",
    model="claude-sonnet-5-6",
    system=(
        "Write your summary as a plain assistant message in this thread first. "
        "Only after that, report it to the coordinator."
    ),
)
```

Cross-thread messages come as a pair of events, both with the text in `content`. `agent.thread_message_sent` gives its destination in `to_session_thread_id` and `to_agent_name`. `agent.thread_message_received` gives its origin in `from_session_thread_id` and `from_agent_name`.

Seen from the primary stream, which is the session-level stream, the summarizer's report arrives as `agent.thread_message_received`, and so would a question from it. The coordinator's task or follow-up leaves as `agent.thread_message_sent`. Those meanings belong to the primary stream only: "sent" and "received" are always relative to the thread whose stream carries the event.